A screenwriting tool wants to jump the cursor to the exact stretch of a plain text draft that backs Claude's comment. The current workaround searches the draft for matching words, which lands on the wrong spot when a line repeats.

Citations in the Claude API supply positions directly. For plain text documents, each citation has type `char_location` and includes the quoted text, the document's index and title, and a character range. Given "The grass is green. The sky is blue.", the second sentence is cited like this:

```json
{
  "type": "char_location",
  "cited_text": "The sky is blue.",
  "document_index": 0,
  "document_title": "My Document",
  "start_char_index": 20,
  "end_char_index": 36
}
```

Counting begins at 0, and `end_char_index` is exclusive. The first sentence, with its trailing space, runs from 0 to 20, which is why the second begins at 20. A Python slice, `draft[start:end]`, follows the same convention.